**Q: I assume that in claude-for-legal's AI impact assessments, anything Claude cites from memory just gets one generic "verify" label. Correct?**

No. The `aia-generation` skill in Anthropic's `ai-governance-legal` plugin specifically replaces a single blanket "verify" tag with three tiers for citations drawn from model knowledge: `[settled]`, `[verify]` and `[verify-pinpoint]`. This sits within a broader instruction that every citation in an AI impact assessment (AIA) be tagged with its source, whether it is regulatory text, a delegated act, guidance or a standard. The skill calls this "source attribution tiering." The three tiers run from stable, well-known references at the low-priority end to pinpoint citations, which the skill says carry the highest fabrication risk.